`compliance_api_logging_enabled` is a setting returned by the effective organization settings endpoint of Anthropic's Compliance API, `GET /v1/compliance/organizations/{organization_id}/settings`. It reports whether compliance logging is on for the organization named in the request. The setting is omitted from the response on plans that do not have the Compliance API, so code that reads the `settings` array should not assume the entry is always there.